# Design note: how Claude for Android limits the data it touches

Claude for Android can act through the phone's everyday apps, a capability supported on all Claude plans. Four design choices govern what it reaches.

**Standard channels.** The connection to other apps runs through the device's sharing system and intent system. These are the same secure methods that all Android apps use.

**Only what the request needs.** Claude uses the current location only when it is relevant to the request, and members of Team or Enterprise plans can't use the location tool at this time. It looks at calendar event details in order to check availability and to create or modify events. Alarms and timers are made directly with the device's standard functions and involve no personal data. Data from Health Connect, Android's centralized health and fitness platform, is read only when a question calls for it and permission has been granted. Health features are in beta on Pro, Max, and Ultra plans only, for US users on Android 14 or later.

**Consent in context.** When a feature such as location or calendar access needs permission, Claude asks at that point and explains why the access is needed. The prompt has three options: Allow once, Always allow, and Don't allow. Claude makes the request only if a specific feature requires it, and a person who declines can keep using the other capabilities.

**Health stays out of memory by default.** Claude doesn't save health information to memory unless the person turns on **Include sensitive topics in memory**. With that setting on, Claude may remember health-related context from conversations.